**`claude_skill_downloaded` (Claude Compliance API)**

`claude_skill_downloaded`, the `ClaudeSkillDownloaded` object in the Claude Compliance API feed at `GET /v1/compliance/activities`, records that a member explicitly downloaded a skill's files to their device. It covers the Download action in Claude, a single file saved from the skill viewer, and an install the member asked one of their Claude apps for. Background syncs to the Claude apps, viewing a skill in the app, and services reading a skill on the member's behalf are not recorded.